**Three places an initial message's image can come from**

An image in the initial user message of a Claude Managed Agents deployment can be base64-encoded data, a file uploaded earlier, or something fetched from a URL. The Anthropic Terraform provider names these three kinds `base64` (holding `data` and `media_type`), `file` (holding the uploaded file's ID in `file_id`) and `url` (holding the address to fetch in an attribute also named `url`). All three are nested under `initial_events.user_message.content.image.source` in the `anthropic_beta_deployment` data source.

```text
initial_events.user_message.content.image.source.base64
initial_events.user_message.content.image.source.file
initial_events.user_message.content.image.source.url
```